**How do I get our CA onto a tunnel? Any size or format limits?**

*I have a concatenated PEM file with several certs, and the tunnel already has one CA active.*

Pull out just the CA you want. MCP tunnels on Claude Platform (research preview) take a single PEM-encoded certificate of up to 8 kB, uploaded here:

```
POST /v1/tunnels/{tunnel_id}/certificates
```

The existing CA isn't an obstacle. A tunnel can hold up to two active CA certificates at the same time, which is what makes zero-downtime rotation possible. The call needs a Workload Identity Federation bearer token with the `workspace:manage_tunnels` scope, plus the headers `anthropic-version: 2026-10-21` and `anthropic-beta: mcp-tunnels-2026-06-22`.